Code that needs to detect a fruitless tool lookup in the Claude API shouldn't wait for an error, because finding zero matches is not a failure for the tool search tool. The response holds the same kind of object that a successful search produces, only with no discovered tools in it. To spot the case, read the `content` of the `tool_search_tool_result` block: its type is `tool_search_tool_search_result` and its `tool_references` array has no entries.